**Can I fetch all our EFS buckets in one call?**

*I tried incrementing a page number myself and wasn't sure that's right. These are Amazon S3 buckets.*

One call works if you have no more than 1,000. The Admin API lists Enterprise Frontier Safeguards (EFS, beta) Amazon S3 buckets at `GET /v1/organizations/external_storage`, newest first. A page holds 20 results by default, and `?limit=` raises that to as many as 1,000:

```
GET /v1/organizations/external_storage?limit=1000
```

Don't compute the page value yourself. Take `next_page` from the response and send it back as `?page=` to get the following page. Since the order is newest first, your oldest buckets are the ones that a default 20-item page would leave out.